**Q: Where do startup, cleanup and error handling belong in a Zoom Video SDK delegate on Windows?**

Four `IZoomVideoSDKDelegate` callbacks cover them. Start audio and video, and subscribe to self, in `onSessionJoin`, which is called after a successful join. Clean up resources in `onSessionLeave`; it has two overloads, one with no arguments and one with a leave reason. Resources tied to a particular user are cleaned up in `onUserLeave`. Errors from the SDK are handled in `onError`.

```cpp
void onSessionJoin() override { /* start audio/video, subscribe to self */ }
void onSessionLeave() override { /* clean up resources */ }
void onSessionLeave(ZoomVideoSDKSessionLeaveReason reason) override { /* clean up resources */ }
void onUserLeave(IZoomVideoSDKUserHelper* helper,
                 IVideoSDKVector<IZoomVideoSDKUser*>* userList) override { /* clean up user resources */ }
void onError(ZoomVideoSDKErrors errorCode, int detailErrorCode) override { /* handle errors */ }
```